**Q: My understanding is that Canopy stops nesting at one level, so a subtask can't be broken down further. Is that what the spec says?**

Yes. The Canopy build plan, the specification for a JIRA-like project management app in Anthropic's archived `riv2025-long-horizon-coding-agent-demo` repository, states "No sub-tasks of sub-tasks". A subtask is a breakdown of a parent issue, and that parent is a story, a task or a bug. Completion is handled in a simple checkbox style, and each subtask contributes to the progress of the parent it is linked to.